**Naming the fields so that a Cobrowse token validates**

For a Zoom Cobrowse JWT to meet strict validation, its payload fields need precise names. The user identifier is called `user_id`, and `user_identity` is the wrong name for it. The other five are `app_key`, `role_type`, `user_name`, `iat` and `exp`. Extra custom claims that are unrecognized should be left out, except where Zoom docs explicitly support them for the developer's SDK version. The Zoom plugin in Anthropic's knowledge-work-plugins repository gives this guidance under the heading "Strict Claim Names (Important)" in its Cobrowse SDK authorization reference.